`anthropic-version` is an optional request header, of type string, on the Claude API's Get Workspace Member endpoint. That endpoint belongs to the beta organization part of the API and retrieves one member of a Workspace through `GET /v1/organizations/workspaces/{workspace_id}/members/{user_id}`. In the reference curl example the header carries the value `2026-10-21`:

```bash
-H 'anthropic-version: 2026-10-21'
```